**I'm adding date logic to our Access Transparency checkpoint verifier. Are there calendar special cases I should hard-code tests for?**

Test two. For the Access Transparency transparency log (beta), a newly fetched checkpoint normally needs signatures from the keys that Anthropic's Published key fingerprints table lists as signing on the fetch date, apart from keys whose algorithm you do not support. The date rules adjust that set:

- **Before February 12, 2027:** leave the ML-DSA-65 key out of the required keys.
- **On the switch date of a planned rotation:** require one of the two ECDSA keys, old or new, namely the one that the checkpoint names.

Useful test cases are a fetch dated February 11, 2027, one dated February 12, 2027, and a switch-day checkpoint naming each ECDSA key in turn.